# Exercises: Predict the Response

Each exercise assumes a Claude API request to `claude-fable-5` with server-side fallback (beta header `server-side-fallback-2026-07-01`), the feature that retries a refused request on another model. No schema is set and Resumable Messages, which has its own rules for the blocks kept in `content`, is off.

**1.** A streamed turn emits a thinking block and two paragraphs of text, then the model refuses. What does the fallback model read?

*Solution.* Only the `text` blocks, from which it continues. The thinking block remains in `content` unread, and nothing already streamed is taken back.

**2.** Repeat exercise 1 without streaming.

*Solution.* The first model's output is omitted and the fallback model begins without it. The omitted output is still billed and appears in `usage.iterations`.

**3.** In exercise 1, which model does `message_start` name?

*Solution.* `claude-fable-5`. Find the answering model in the last `fallback` block's `to.model`, or in the `fallback_message` entry of the final `message_delta`. Had the refusal preceded all output, `message_start` would name the fallback model.

**4.** A refusal arrives mid-stream while the input of an MCP tool call is still open. Is it retried?

*Solution.* No. An open tool-use block for a client, server or MCP tool prevents the retry. The refusal is returned, the block's input can be truncated, and a token for the caller's own retry may be present. The non-streaming version of this request is retried.

**5.** A response contains `fallback` blocks and a `fallback_message` entry. Did the user get an answer?

*Solution.* Not necessarily. When all models decline, those markers are still present, one block per handover, and `stop_reason` is `refusal`.